**On Claude Opus 5.6, can my UI drop `text` blocks between tool calls and read only `thinking` blocks?**

*A colleague told me all mid-task narration lives in `thinking` now.*

Your colleague is only partly right, and dropping `text` would lose some narration. Claude Opus 5.6 splits its between-tool notes by length. A note that runs longer than a sentence or two becomes a progress update, which is a `thinking` block placed ahead of a tool call. A briefer remark remains an ordinary `text` block. Claude Sonnet 5.6 and Claude Sonnet 5.5 follow the same split.

For any of these three models on the Claude API, have the UI read both block types. Progress updates are a beta feature, and their blocks are empty under the default `display` value of `"omitted"`.